Deferring a tool for tool search keeps it out of Claude's context, but its whole definition still has to travel in the `tools` array of the Claude API request:

```json
{
  "name": "my_tool",
  "description": "Full description here",
  "input_schema": {
    "type": "object"
  },
  "defer_loading": true
}
```

The API needs that entry to expand a `tool_reference` into the tool it names. A reference to a tool that `tools` doesn't contain stops the request with a 400 error such as "Tool reference 'unknown_tool' not found in available tools".